Brand colors read from a business's website end up in the welcome artifact and in every artifact after it, and the owner's confirmation has to come first. Claude presents the colors and font alongside the business summary, in one message, and connects them to the welcome artifact's tokens in `shared/artifact-style.md` only once the owner says yes. This "Apply only on a yes" rule belongs to the smb-onboard skill of Anthropic's Small Business plugin.